Rashid pasted the values his cloud contractor sent him into the connection form, and the form refused them. He manages IT for a chain of bike shops and couldn't see a typo.

In Claude Tag's **Connect a Google Cloud identity** dialog, a rejected **Workload identity provider** or **Service account to act as** value means the entry doesn't match the form that the field describes. Two causes are the usual ones:

- The resource name carries the Google Cloud project ID instead of the project number.
- The service account is a default one.

Rashid should compare each value with the field's description. If the resource name contains the project ID, he asks the contractor for the version with the project number. If the service account is a default one, he needs a service account created for the purpose instead. The dialog is under **Cloud roles** on the **Federated agent access** page.